Running a security review, learning the rollout timeline, and finding out what to do now to prepare are among the tasks Anthropic addresses for admins as Chat and Cowork merge into unified Claude. Those subjects, along with how the merged experience simplifies governance for admins, are covered in Anthropic's on-demand webinar titled "Unified Claude: What it means for admins."